Working out the full input size of a Claude API request that uses prompt caching takes a sum, because no single one of the three token counts holds it:

```text
total_input_tokens = cache_read_input_tokens + cache_creation_input_tokens + input_tokens
```

The first term is tokens read from the cache, and the second is tokens written to it. The last term is typically much smaller than the total. A 50-token question about a cached 200k-token document makes 200,050 tokens overall but shows just 50 there, since only tokens following the last cache breakpoint are reported in `input_tokens`.